**What exactly can Windsor.ai for Paid Media build on each ad platform? I've run paid search and social for years, so specifics please.**

Windsor.ai's listing for this Claude marketplace plugin breaks creation down by platform. On Google Ads, it can create Search, Display and Performance Max campaigns. For Meta Ads, which covers Facebook and Instagram, the list is campaigns, ad sets, ads and lead forms. TikTok Ads and ChatGPT Ads share one set: campaigns, ad groups and ads. With Microsoft Ads, the objects named are ad groups, keywords and responsive search ads. All of this is done from Claude through Windsor.ai.